**`ClaudeSDKClient` (Claude Agent SDK for Python)**

`ClaudeSDKClient` runs an agent in the Claude Agent SDK for Python. It is opened with `async with` and receives a `ClaudeAgentOptions` object through its `options` argument. Awaiting `client.query()` sends a prompt. Iterating over `client.receive_response()` with `async for` then yields the messages to handle, which are `AssistantMessage`, `UserMessage` and `ResultMessage` objects.

```python
from claude_agent_sdk import ClaudeSDKClient, ClaudeAgentOptions

options = ClaudeAgentOptions(model="claude-sonnet-4-6")

async with ClaudeSDKClient(options=options) as client:
    await client.query("Do the thing")
    async for message in client.receive_response():
        # handle AssistantMessage, UserMessage, ResultMessage
        ...
```